**Q: I changed where our Claude Tag bundle applies, went back to the Slack thread we'd been using all morning, and Claude acted exactly as before. Is the setting broken?**

An existing thread is the wrong place to check. In Claude Tag, changing where a bundle applies takes full effect only in new threads. A thread that is already running keeps the skills, plugins, and custom instructions it started with, so start a new top-level thread to test your change.

Connectors are a partial exception. A connector added after a thread started still works in that thread if someone asks Claude to use the service by name. You can use a newly added service in your morning thread that way, but updated skills, plugins, or instructions need a new thread.